**`lookup_order` definition and policy**

`lookup_order` is the custom tool through which the example Claude Managed Agents (beta) support agent reaches the order API, and it has no other route. In Python:

```python
{
    "type": "custom",
    "name": "lookup_order",
    "description": "Look up one order by its ID. Returns the status, the items, and the delivery date.",
    "input_schema": {
        "type": "object",
        "properties": {
            "order_id": {"type": "string", "description": "The order ID from the ticket"},
        },
        "required": ["order_id"],
    },
}
```

It stays on `always_allow`, the default for custom tools. That is acceptable because the tool only reads, and your application holds the API key and checks each call, including that the ticket's sender owns the order.